`managed_settings_invalid` and `remote_settings_required_unavailable` are values that the TypeScript Agent SDK's `startup_failure_reason` field (v0.3.274 or later) can hold when Claude Code refuses to start. `managed_settings_invalid` covers three situations: the managed policy settings couldn't be read, the organization pin names no organization, or managed model restrictions leave no permitted model for the Default option. `remote_settings_required_unavailable` means that managed settings the organization requires couldn't be loaded.